Marcus, a sysadmin at a bike retailer, has written down which tokens his server holds and where each may be sent. Now he needs to know where that list goes and who should own it. For Claude Code's self-hosted Agent Proxy, the list is the secrets file, a YAML file on the proxy's machine. The proxy finds it through the `SELF_HOSTED_AGENT_PROXY_SECRETS_FILE` environment variable.

On a VM, the file should be mode 640 and owned `root:agent-proxy`, which lets the proxy's account read it but not change it:

```bash
sudo install -m 640 -o root -g agent-proxy secrets.yaml /etc/agent-proxy/secrets.yaml
```

He then runs `sudo systemctl edit agent-proxy` and adds:

```ini
[Service]
Environment=SELF_HOSTED_AGENT_PROXY_SECRETS_FILE=/etc/agent-proxy/secrets.yaml
```

The proxy reads the file only at start, so he finishes with `sudo systemctl restart agent-proxy` and checks that it started.